`artifact_type` and `title` are fields of `ArtifactRetrieveResponse`, the artifact version metadata object in the Claude Compliance API. `artifact_type` gives a MIME-like artifact type, with `application/vnd.ant.code` as one example, and `title` gives the artifact title. Each of them is a string that can also be null.

```
artifact_type: string or null
title: string or null
```